Tobias is testing a virtual camera for a yoga studio's streaming app on Windows. Registering his custom video raised no error, yet the other participants in the Zoom session see nothing, and the log line he put at the start of his sending loop never prints.

The Zoom plugin's Send Raw Video example for the Zoom Video SDK on Windows (in anthropics/knowledge-work-plugins) lists this under "Video Not Showing" and gives the cause as not calling `startVideo()` after setting the custom video source. The call is required. It is what triggers `onStartSend`, the callback on the `IZoomVideoSDKVideoSource` implementation, and in the example that callback launches the thread that sends frames. The fix is one line after registration:

```cpp
videoHelper->setExternalVideoSource(source);
videoHelper->startVideo();  // Required!
```

Registration alone does not get frames in front of participants.